A games studio's lawyer learns that a rival released a title with similar artwork, a lookalike logo and mechanics that may come from a departed employee's notes. Several kinds of rights seem tangled together, and she is unsure where to begin.

The infringement-triage skill in the ip-legal plugin of Anthropic's claude-for-legal repository tells Claude to ask first which right is at issue: trademark, copyright, patent, trade secret or mixed. Her case is mixed, so the instruction is to run each right separately and not blend them. The artwork, logo and notes each get their own analysis.

Next comes a common intake with four items. Party posture asks whether her client is the senior party, asserting the right, or the accused. The other three are jurisdiction, timing and exhibits. Only after that does the skill walk the factors specific to each right.